Week-over-week averages in the claude-for-manufacturing plugin's trend leave out any day whose inputs were incomplete, and each average states the number of days it rests on. Such a day is not erased from the chart: metrics that have values are plotted and marked partial, while each null metric becomes a gap. These rules come from the pulse day record contract, which governs the per-site daily history that `morning-plant-pulse` stores, and they apply whenever a record carries this flag:

```yaml
data_complete: false
```